**From an opening message to something you can hand over**

Devika volunteers as secretary of her neighborhood garden association and has to produce the annual report for members. She cares about getting it right. So far she has only thought of an AI assistant as something for quick questions, and she wants to learn how to carry a whole piece of work through with Claude until she is willing to send it out.

Claude 101 on Claude Academy fits that goal. It teaches how to collaborate with Claude on work you care about, and it spans the full distance from the first message to a result that is ready to share. For Devika, that distance runs from her opening request to a finished report.

Claude 101 appears under "Start here" in the "Claude for personal use" collection, at https://academy.claude.com/collections/claude-for-you.